"Modified Version" is the SIL Open Font License 1.1's term for any derivative of a licensed font. A derivative qualifies when it is made by adding to, deleting or substituting, in part or in whole, any components of the Original Version (the components as the Copyright Holder(s) distributed them). Changing formats also produces one, as does porting the Font Software, the licensed files, to a new environment. Anthropic reproduces the license in THIRD_PARTY_NOTICES.md of anthropics/skills.